User profile calls on Claude Models on Google Cloud (Anthropic managed) fail with older SDK clients, in three ways. Five clients send the calls to the workspace URL: Python before 2.3.0, TypeScript `@anthropic-ai/google-cloud-sdk` before 1.1.1, Java before 3.3.0, C# `Anthropic.GoogleCloud` before 1.0.1 and PHP before 1.3.0. Go before 2.3.0 has only `client.Beta.UserProfiles`. Ruby before 2.3.0 raises `NotImplementedError`. Use the latest client, or call the organization-level base URL.